**When the Claude prompt cache lifetime starts**

The cache lifetime (TTL) in Claude API prompt caching is measured from the start of the request that writes or reads the entry, not from the end of its response. Generation time counts against it, so the window for a follow-up request equals the lifetime minus the generation time. When requests produce long responses and the next request might not start until the lifetime has elapsed, the 1-hour cache TTL is the option to use.